When end customers should receive a product's own data and not open-ended text from Claude, the approach is to have Claude hand back only values that the application looks up. A product ID is a typical case: Claude supplies the ID, and the code retrieves what it refers to. The Claude API feature for this is structured outputs, and using it this way is one of the guardrails that limit output so an offering counts as non-promptable.